**Does it matter who writes a project document, a person or Claude, when it comes to file checks?**

It matters, and so does where the writing happens. In claude.ai projects, file checks (beta for Claude Enterprise) let your AI security server rule on:

- documents a member saves;
- documents that Claude Code or Cowork writes on a member's computer while signed in with that member's account;
- files, a spreadsheet for example, that Claude saves to the project from the environment where it runs code.

The exclusion is project documents that Claude writes in that code environment. Also find out which projects version your members have, since the new version of projects isn't checked, or isn't always checked.